**Do I have to set a calendar reminder for my MCP tunnel's server certificate, or does the Helm chart take care of it? We use programmatic access.**

Renewal is automatic in that mode. The Anthropic Helm chart for Claude Platform MCP tunnels (research preview) installs a CronJob whose name is the Helm `fullname` plus `-cert-renew`. It executes `setup renew-cert` once a day on the schedule in `serverCert.cronSchedule`, which defaults to `0 0 * * *` UTC.

The job does nothing until the certificate's remaining life falls within `serverCert.renewBefore`, which is 30 days by default. Keep some monitoring anyway: watching the expiry date and confirming that a renewal finished are still your responsibility.